**Can I pull a week of per-minute Claude token usage in a single call?**

No. With `time_bucket_width=1m`, a request to the Usage and Cost Analytics API (beta) can span at most 24 hours, so a week of per-minute data takes seven requests. The `time_bucket_width` parameter splits results into UTC buckets of `1m`, `1h`, or `1d`, and setting it to any of them makes `ending_at` required. One day per minute in the Python SDK:

```python
client = anthropic.Anthropic()

rows = client.beta.organization.analytics.usage.list(
    starting_at="2026-09-01T00:00:00Z",
    ending_at="2026-09-02T00:00:00Z",
    time_bucket_width="1m",
    order_by="time",
)
```

The cost endpoint accepts the same time buckets under the same rules.